A florist has a website her nephew built years ago, and she wonders whether search engines and AI assistants can make sense of it. She hasn't linked any accounts or tools to Claude and assumes that rules out a proper review.

It doesn't. Anthropic's Small Business plugin, kept in the GitHub repository anthropics/knowledge-work-plugins, has a skill called seo-ai-visibility, which includes an audit checklist for a site's search and AI visibility. The audit runs on any public website with no connector, meaning no linked tool is required. The method is to fetch the pages, read the HTML and record what is there.

In Cowork, the plugin installs from claude.com/plugins. In Claude Code, the commands are:

```bash
claude plugin marketplace add anthropics/knowledge-work-plugins
claude plugin install small-business@knowledge-work-plugins
```

After installing, she can describe what she needs in plain English.